No ranking metric correlated significantly with measured binding affinity (KD) in the organisers' analysis of round 2 of the Adaptyv EGFR competition, which covered ipTM, iPAE and ESM2 pseudo-log-likelihood. A matching statement on ipTM and interaction affinity is attributed to Pacesa et al., the BindCraft paper in Nature (2025). Confidence filters of this kind enrich for binders over non-binders on a pass/fail basis and do not predict how tightly a design binds, according to the thresholds reference of the binder-gauntlet skill in anthropics/life-sciences.